**Q: I'm new to Managed Agents. Do I have to write out a big configuration block to give my agent the standard agent tools when I create it?**

No. When you call Create Agent (`POST /v1/agents`, in the Claude API's Managed Agents beta), you include the agent toolset by adding one entry to the `tools` array:

```json
"tools": [
  {
    "type": "agent_toolset_20260401"
  }
]
```

A toolset is a bundle of tools added through a single entry, and `agent_toolset_20260401` is the type that identifies the Managed Agents agent toolset. In Anthropic's example request, that entry holds its `type` and no other fields. Send the request with the header `anthropic-beta: managed-agents-2026-04-01`, which this beta endpoint requires.